Survey results in Claude Enterprise update while the survey is still live. They include the response rate, a breakdown by surface and group, bar charts for multiple-choice questions, and a feed of written answers that can be filtered by group. Results can be exported to CSV. Responses aren't anonymous, since the export includes each respondent's email. They go to the organization's admins, and Anthropic accesses them only as needed to run the service. Regulated data such as PHI (protected health information) should not be put in responses.